**Worked example: model settings for a team using Claude Code**

Priya maintains a repository and collects five requests from her team. She matches each to a Claude Code setting. All the keys she picks are allowed in any settings file: user (`~/.claude/settings.json`), project (`.claude/settings.json`), local (`.claude/settings.local.json`) or managed (deployed by the organization). She uses the project file.

*Request 1: "Have a backup when our primary model is overloaded."* Priya chooses `fallbackModel`, which names backup models for that situation.

*Request 2: "The Default entry in `/model` should stay on our approved list."* The team already keeps an `availableModels` allowlist. Adding `enforceAvailableModels` keeps the `/model` Default choice inside that allowlist.

*Request 3: "Give us a standard effort level."* `effortLevel` sets a default. Priya tells the team its limit: the default covers models that have no saved level of their own.

*Request 4: "Fast mode should be a deliberate choice."* Two keys touch fast mode. `fastMode` turns it on for sessions where it is available, which is not what was asked. `fastModePerSessionOptIn` requires developers to turn fast mode on each session, so Priya selects that one.

*Request 5: "Our scripts read an environment variable."* `env` sets environment variables for every session and its subprocesses, which means processes launched from a session receive them too.

Her final list is `fallbackModel`, `enforceAvailableModels`, `effortLevel`, `fastModePerSessionOptIn` and `env`.